A surveying firm has a particular routine for turning field measurements into client reports. Its developer has three agents (one each for boundary, drainage and site work), and he keeps retyping the same procedure into each of them, with the copies drifting apart over time.

Claude Managed Agents (beta, header `managed-agents-2026-04-01`) offers Skills for this situation. Skills are reusable, filesystem-based expertise that you attach to an agent for domain-specific workflows. The developer can capture the reporting routine as a skill and attach it to each agent that needs it, in place of the retyped copies.

Skills answer a different question from permission policies. A skill supplies know-how for a workflow, while a permission policy controls which agent, MCP and custom tool calls can run.